**Tool permissions on a connector's page**

**Tool permissions** is the part of a connector's page in Claude where a developer checks the tools of a custom connector, an MCP server added by URL. Every tool that the server advertises should be listed there, carrying the name and description that the developer gave it. Claude reads those names and descriptions when it decides to call a tool.